**My Claude coding agent needs several context windows to finish a project. Should every window get the same prompt?**

No. Give the very first context window its own prompt. A context window is the span of text that Claude can work with at one time, and a long project runs through several of them. Use the opening window to build a framework for the job: have Claude write the tests and create the setup scripts. Every window after that gets a different prompt, one that tells Claude to iterate on a todo-list. In practice your agent harness holds two prompts, a setup prompt that runs once and an iteration prompt that runs for each later window.